Holding `read:org_audit` gives an Enterprise Admin API key more than configuration data. In a Claude Enterprise organization that has the Compliance API enabled, the scope also reads what members have produced: their chats, files, projects, artifacts, and session transcripts. That access to member content is conditional on the Compliance API being enabled, so the scope's reach into conversations follows that setting.